Faster, more confident decisions across a business are the stated aim of one entry under Business intelligence in Anthropic's Powered by Claude directory, which collects businesses that use Claude. The listing presents the product as the agent-powered intelligence platform for making those decisions, and the company it describes is Triple Whale.